**Showing an agent's progress in your own application**

An application that wants to log what an agent is working on, or draw its own progress display, can read structured tool calls from the Claude Agent SDK message stream. Those calls come from the task-tracking tools, which Claude uses to write a todo list and change item statuses while it works. This only happens when the session has the tools. Claude Opus 4.7, Claude Sonnet 4.6, Claude Haiku 4.5 and earlier models get them by default, and any other model needs an opt-in before the todo-tracking calls appear.